Sign-in issuers, configured in `auth.issuers`, are one of several access settings to bring up to date in the old configuration files during a self-hosted Claude Managed Agents rollback. Put the current value in; with the old value, one person might be able to pass as another. While editing those files, update each credential that you replaced during or after the upgrade, and strip out access that the new files don't allow, such as a group's role or an allowed host.